A member of the small team that runs a publisher's internal agent suspects that some older guidance, such as one piece written for a discontinued print series, is never used anymore. He needs a rule for removal and a way to see what gets used.

The `CONTRIBUTING-skills.md` template in Anthropic's single-agent-loop-kit supplies both under its heading "Retiring things". Skills are the pieces that the agent loads on demand, and the template says that skills nobody has loaded in a quarter get deleted. Usage is shown by this command:

```
/skill-doctor
```

He runs `/skill-doctor` and looks for skills that went unloaded for a quarter, and those are deleted. This rule depends on usage. A separate rule in the template removes skills that no longer help after a model upgrade.